The `ReviewExpiryDays` setting has a unique status in customer-owned storage on Amazon S3, part of Enterprise Frontier Safeguards (EFS, beta). Customer-owned storage keeps a workspace's Sealed Safety Data in a bucket in your own cloud account. After the bucket and the IAM roles exist, setting `ReviewExpiryDays` is the only change you can make. The bucket, its bucket policy, its KMS key's policy and the roles must otherwise stay as created, because Anthropic's checks fail when they find any other change.